Before rolling out a tool to her team, a research director wants to know which industries come with ready-made company lists. Her analysts cover software, health, energy, retail and freight. The sector seed reference (`sector-seeds.md`) of the S&P Global plugin's funding-digest skill, in the anthropics/financial-services repository, lists seeds, the starter companies used when a user names a sector but no companies. It groups them under five sectors:

- **Technology / Software:** AI / Machine Learning, Cybersecurity, Cloud Infrastructure / DevTools, Fintech, Vertical SaaS
- **Healthcare / Life Sciences:** Biotech / Pharma, Digital Health, Medical Devices
- **Energy / Climate:** Climate Tech, Clean Energy
- **Consumer:** E-Commerce / Marketplace, Consumer Social / Media
- **Industrials / Logistics:** Logistics / Supply Chain, Robotics / Automation, Space / Aerospace

Her freight analyst, for instance, would start from the Logistics / Supply Chain list.